**How to ask Claude a question through the USAFacts Government Data Connector**

The USAFacts Government Data Connector gives Claude access to government data organized and maintained by USAFacts, so that you can ask about the state of the nation. These steps take you from its listing to a first question.

1. **Add the connector.** Its page in the Claude marketplace has an "Add to Claude" link, which opens in a new tab.

2. **Open your prompt with the trigger phrase.** To use the connector, start the prompt with the words "use usafacts". Any prompt can begin this way.

3. **Follow the phrase with your question.** A complete prompt combines the two parts:

```
use usafacts What's the national debt, and how fast is it growing?
```

4. **Borrow a starter question if you need one.** For people who are unsure where to begin, the listing proposes five prompts. The national debt question above is the first. The other four are:

- "How does unemployment in my state compare to the national rate?"
- "What's actually driving inflation right now... rent, groceries, or something else?"
- "Where does federal spending go, and which agencies spend the most?"
- "How is the population in my state changing?"

Two of the five starters refer to "my state", one comparing state unemployment with the national rate and one asking about population change. The remaining three deal with debt, inflation and federal spending.